Every Friday, a recruiter builds a hiring summary by hand. He copies candidate replies from Gmail, interviewer comments from Slack, scorecards from Google Drive and next week's interview slots from his calendar, then pastes everything into one document.

Claude Cowork, a mode of Claude inside the Claude desktop app, can take over this job. His part has three steps:

1. Point Cowork at a folder on his computer.
2. Connect the apps where the work lives, such as Gmail, Slack, Google Drive and his calendar.
3. Describe what he wants done, in this case the weekly summary.

Claude then makes a plan, works through the steps and uses the tools and files that it needs. It saves a real deliverable back to the folder, so the finished summary is waiting there as a file.